After switching a fitness app's workout-plan writer to live output, the developer noticed two dashboard columns going blank: why each reply ended, and how long it was in tokens. The old code read those values from one JSON response, and now there is a series of events.

In a streamed Claude Messages API response (Server-Sent Events, enabled with `"stream": true`), both values arrive near the end, in the `message_delta` event. The stop reason is at `delta.stop_reason`, and the output token count is at `usage.output_tokens`. A `message_stop` event then ends the stream.

```
event: message_delta
data: {"type":"message_delta","delta":{"stop_reason":"end_turn"},"usage":{"output_tokens":12}}

event: message_stop
data: {"type":"message_stop"}
```

The app records `end_turn` and 12 from `message_delta` in this example, then writes the dashboard row on `message_stop`, whose data holds only its `type`.